If two enabled destinations in an organization both cover the same workspace, the Claude API sends that workspace's OpenTelemetry spans to both, because spans go to each enabled destination covering the workspace. What defines each target is its OTLP/HTTP endpoint, the headers attached to every delivery, the content of the exported spans, and its workspace coverage. This organization-owned resource is the telemetry destination, represented in the beta API as `BetaTelemetryDestination` with `type` set to `telemetry_destination`.